Before a quarterly cleanup, an IT manager at a publishing house starts a spreadsheet and asks each department which Claude add-ons they built and whether anyone still uses them. As an Owner on a Claude Enterprise plan (Team plans work too), he can skip the survey. The "Inventory" tab in Organization settings > Plugins & skills lists every skill and plugin the organization governs, including those users created for themselves. Each row gives the item's source, version, capabilities, audience, and how many people used it in the last 30 days, which shows him what has gone quiet. One limit applies: for skills and plugins that users created, the Inventory tab shows metadata and sharing status only. He cannot read those items' files there.